**Ending a reply mode trial in a Claude Tag channel**

A team has spent two weeks running Claude in `#design-review` with the `mention_only` reply mode, under which Claude replies when a person @-mentions it. The team now wants Claude's default behavior back. These steps use the Claude Tag API, which is in beta (header `experimental-claude-tag-2026-10-21`) and open to Claude Enterprise organizations only.

**1. Target the channel, not the workspace.** Reply mode is stored on channels alone. A workspace's JSON shows `reply_mode` as `null` at all times, and an Update Slack Workspace request carrying any other value returns `400`.

**2. Don't try to clear it.** Because this channel stores a mode, sending `null` gets `400`. A `null` passes harmlessly, with no change, only when the target is a workspace or a channel that stores no mode.

**3. Store `automatic` instead.** Writing this mode is how you restore the default. Send it with Update Slack Channel:

```json
{
  "settings": {
    "reply_mode": {"type": "automatic"}
  }
}
```

**4. Keep the object wrapper.** Each of these values is refused with `400`, whether it goes to a channel or a workspace:

```json
"automatic"
{}
{"type": "default"}
```

The first is a bare string, the second lacks `type`, and the third names a `type` that isn't a reply mode.

**5. Tell the team that the change can be undone by hand.** If someone later selects a mode in Slack or claude.ai, that choice replaces the `automatic` you stored. Claude Tag read-only mode doesn't block it.